**`case event.type` as a progress display (Claude Managed Agents beta, Ruby SDK)**

`case event.type` dispatches on the Symbol that names each streamed session event. For showing progress, two branches produce output: `:"agent.message"` prints the text of each content block, and the tool-use branch prints `event.name`. The stream delivers further event types as well, which the `else` branch ignores.

```ruby
case event.type
in :"agent.message"
  event.content.each { |block| print block.text }
in :"agent.tool_use" | :"agent.mcp_tool_use"
  puts "\n[Using tool: #{event.name}]"
else
  # ignore other event types
end
```

A complete loop adds branches for approvals, idle, error and termination.